**Q: RAG in a few sentences, please. What is it for?**

RAG is short for retrieval augmented generation, a technique that joins information retrieval to language model text generation. It applies to large language models in general, including Claude. The goals are output that is more accurate, more relevant, and better grounded in evidence.

The benefit comes from giving the model information that lies outside its training data. Documents from an external knowledge base are passed into the model's context window when a query arrives, so it can draw on that text and lean less on what it memorized. That reduced reliance on memorization improves the factual accuracy of the generated text.